**Reusing an MCP server authorization across Inspector clients**

After authorizing an MCP server in one MCP Inspector client, you are not prompted again when you open a persistent connection to it from the shell. The reason is shared storage: `oauth.json` and the secret store are common to the Inspector clients. One limit applies to the persistent client, which performs OAuth when it connects and leaves mid-session step-up to the one-shot `mcp-inspector --cli`. That persistent client is the experimental `mcpdo`, and its OAuth step happens during `mcpdo connect`.